`except anthropic.APIStatusError as e:` is broad enough in the Claude API Python SDK to catch any non-2xx response, yet it can still separate cases through `e.type`, the API error type string. An `if` tests for rate limiting and an `elif` tests for overload:

```python
try:
    msg = client.messages.create(...)
except anthropic.APIStatusError as e:
    if e.type == "rate_limit_error":
        ...  # handle rate limiting
    elif e.type == "overloaded_error":
        ...  # handle overload
```

Overload is retryable, and rate limiting is too, except for a spend-cap 429.